One client of a kitchen-remodeling firm has approved a design, and that client's conversation with the planning agent now needs access to the contractors' task board. The developer's first idea was to edit the shared agent, which every other client's conversation is also built on. Claude Managed Agents has a narrower option. `sessions.update()` can replace `agent.tools` and `agent.mcp_servers`, the list of MCP (Model Context Protocol) servers, on a session that already exists.

The session must be `idle` when the call is made. The replacement is a session-local override, so it applies to this client's session and the agent object stays as it was. The developer sends the new server in `agent.mcp_servers` along with an `mcp_toolset` entry for it in `agent.tools`. Credentials are the limit: `vault_ids` is create-only, so the vault holding the board's OAuth credentials must have been attached when the session was created.